To delete an organization webhook endpoint from the command line, set `WEBHOOK_ENDPOINT_ID` to the endpoint's ID and `ANTHROPIC_API_KEY` to the API key, then run this curl command against the Claude API:

```bash
curl https://api.anthropic.com/v1/organizations/webhooks/$WEBHOOK_ENDPOINT_ID -X DELETE -H 'anthropic-version: 2026-10-21' -H 'anthropic-beta: webhooks-2026-10-07' -H "Authorization: Bearer $ANTHROPIC_API_KEY"
```

The request invokes the beta method Delete Organization Webhook Endpoint. The `anthropic-beta` header is required and `anthropic-version` is optional. Anthropic must first enable the feature for the organization, and it is unavailable where HIPAA readiness is enabled.